A data engineer supporting a fund's accounting team has to pull a long month of swap activity and worries that one large request will time out. She also wants to see which fields the repricing depends on.

The skill `tres-asc845-swap-reprice-skill`, in the TRES Finance plugin for Claude Code, fetches the legs in scope with the TRES `subTransaction` query and these fields:

```graphql
{
  id
  amount
  balanceFactor
  timestamp
  fiatValue
  isManualFiatValue
  belongsTo { id name }
  asset { assetClass { symbol } }
  tx { id identifier classification { activity } }
  flowRule {
    ruleName
    integrationAccount { name value }
  }
}
```

Here `tx` is the parent transaction with its classification activity, and `flowRule` carries the `integrationAccount`. To avoid timeouts, the skill paginates in batches of 50. It then saves the combined results to a JSON file, which becomes the input for its orchestrator script, `orchestrate_reprice.py`.